**The `limit` parameter of List Users (Claude API)**

`limit` is an optional numeric query parameter of List Users, the Claude API endpoint `GET /v1/organizations/users` that lists an organization's members. It sets the number of items returned per page. The default is `20`, the minimum is `1` and the maximum is `1000`. This request asks for pages of 100 members:

```bash
curl "https://api.anthropic.com/v1/organizations/users?limit=100" \
    -H 'anthropic-version: 2026-10-21' \
    -H "Authorization: Bearer $ANTHROPIC_API_KEY"
```